**Is text after tool results banned everywhere now?**

*A colleague told me the Claude API no longer allows a text block following `tool_result` blocks. Do I have to rewrite all my old tool loops?*

No, the ban is narrower than that. The rule that a reply may hold only `tool_result` blocks applies when you answer programmatic tool calls, which Claude's code makes from the code execution container (`code_execution_20260120` or later). Replies to regular client-side tool calls can still carry text content after the tool results.

To confirm that a call is programmatic, check the `caller` field on its `tool_use` block:

```json
"caller": {
  "type": "code_execution_20260120",
  "tool_id": "srvtoolu_xyz789"
}
```

Whenever calls like that are pending, leave the text out of your message. Loops that handle only regular client-side calls need no change.